`thinking` blocks in `content` and the field `usage.output_tokens_details.thinking_tokens` are the two places in a Claude API response that show whether Claude thought before answering. Check both when debugging. The `display` setting in the request's `thinking` field helps with the next step: send the request again with `display` set to `"summarized"`, then read the reasoning to see where Claude misread the prompt.